**`client.organization().telemetry_destinations()`: create, retrieve and update in the Anthropic Rust SDK**

`client.organization().telemetry_destinations()` is the Anthropic Rust SDK resource for an organization's telemetry destinations. Among its methods, `create`, `retrieve` and `update` all return a `TelemetryDestination` once awaited. An existing destination is addressed by the `{destination_id}` path segment, and the update request uses `POST`.

| Method | Endpoint |
| --- | --- |
| `create(TelemetryDestinationCreateParams)` | `POST /v1/organizations/telemetry_destinations` |
| `retrieve(TelemetryDestinationRetrieveParams)` | `GET /v1/organizations/telemetry_destinations/{destination_id}` |
| `update(TelemetryDestinationUpdateParams)` | `POST /v1/organizations/telemetry_destinations/{destination_id}` |